The Anthropic Sandbox Runtime (srt) README warns that exfiltration vectors may exist even with domain allowlists, the lists of domains that a sandboxed process may reach. Its example is `github.com`: allowing that domain lets a process push to any repository. To prevent this, the README says, a custom MITM (man-in-the-middle) proxy with proper certificate setup can inspect and filter specific API calls.